After folding a subagent into the main loop of a university's advising assistant, an engineer sees two tasks score differently and one take a new path with the same score. The change block in `skill/templates/PLAN.md`, from Anthropic's single-agent-loop-kit, has lines for both cases and more:

```
- Tasks that changed score, each with its cause from the trace:
- Tasks that changed route but not score, and what the new route costs:
- What was edited in the main agent's prompt and tool list:
- Checked with no model (unit tests, direct tool calls):
- Reruns, if any: variant names, the commit each side ran on, and each task over all reps:
- Skipped or not measured:
```

She reads the traces to explain the two score changes and notes what the new route costs. If she reruns, she logs the variant names, each side's commit and every task across all reps.